**Questions and answers on timing in the Usage and Cost Analytics API**

*What is this API, and when did it appear?*
The Usage and Cost Analytics API is Anthropic's interface for reporting token usage and cost. Anthropic announced it as a beta in the Claude changelog on October 29, 2026, for the Enterprise and API account types.

*How finely can results be divided over time?*
Three bucket sizes are offered, where a bucket is the interval that one slice of the results covers. Usage and cost can be split into daily buckets, hourly buckets, or per-minute buckets.

*How soon does activity show up?*
The typical refresh time is within 4 hours. That figure is the usual case and not a limit, since a refresh can take up to 24 hours.

*Do per-minute buckets mean the data is live?*
No. Bucket size sets how finely the results are sliced, while refresh time sets when the data becomes available. A per-minute breakdown is subject to the same delay as a daily one: typically within 4 hours, and up to 24.

*Which bucket suits which question?*
Someone tracking cost across a month could use daily buckets. Someone examining a short burst of usage could use hourly or per-minute buckets, keeping in mind that the data for that period may need up to 24 hours to refresh.